**One secret per subscription: how MCP webhook deliveries are authenticated**

An MCP server that delivers events by webhook holds just one credential for each subscription, the signing secret. That small credential surface is a design goal stated in SEP-3415, the MCP Events extension created 2026-10-05, which follows the same approach that Stripe, GitHub, Slack and Twilio take for their webhooks. A callback behind infrastructure that demands transport-level authentication, such as an mTLS-only mesh, should point at a tenant-controlled forward proxy that re-authenticates downstream. Between the server and the callback endpoint, the extension defines one authentication mechanism and no other: HMAC.